An IP allowlist is the wrong way to admit OpenTelemetry span deliveries on Claude Platform on AWS, since the addresses that they originate from can change. Authenticate them with a request header instead, for example the `authorization` header configured on the destination (the OTLP endpoint and credentials that the API uses for export). Apart from any configured headers, every delivery that the Claude API makes identifies its sender with `User-Agent: Claude-Platform`.